A wedding planner's dashboard holds a venue photo, the couple's written brief and a caterer found through its vendor search. Its developer assumed each kind of material needed its own request field, or its own call, and was about to stitch three replies together.

One user message can hold all of it. In the Claude API C# SDK, a `UserMessageParam` has a `Content` that is a `List<ContentBlockParam>`, and four block types go into that list: `ImageBlockParam` for pictures, `DocumentBlockParam` for documents, `SearchResultBlockParam` for search hits and `TextBlockParam` for plain text. Spell the list type out, because a bare `[...]` for the message's `Content` is error CS9174.

```csharp
new UserMessageParam
{
    Content = new List<ContentBlockParam>
    {
        new ImageBlockParam { Source = new UrlImageSource { Url = "https://example.com/barn.jpg" } },
        new DocumentBlockParam { Source = new PlainTextSource("80 guests, outdoor dinner."), Title = "Brief" },
        new SearchResultBlockParam
        {
            Source = "https://vendors.example.com/oak",
            Title = "Oak Catering",
            Content = [new() { Text = "Serves up to 100 guests." }],
        },
        new TextBlockParam { Text = "Do this venue and caterer suit the brief?" },
    },
}
```